After a restart, a finance team notices that replies in yesterday's Slack threads no longer reach the earlier analysis. Their engineer, Olumide, had deployed a sample bot unchanged.

The cause is where the link between thread and conversation is stored. The Claude Cookbook's Python Slack data analyst bot (April 8, 2026) uses one Claude Managed Agents session per Slack thread. It records the pairing in a dictionary held in memory, keyed by `thread_ts`, the value that identifies the thread:

```python
thread_sessions: dict[str, str] = {}

# after the session is created
thread_sessions[thread_ts] = session.id
```

That mapping is what sends follow-up replies to the same session, and sessions stay open so they can accept those replies. For production use, two changes are called for: persist the mapping so it survives outside the running process, and archive sessions when their threads go stale.